When Claude needs to open webpages, read them, and act on them inside a browser that your application operates, it can draw on both structural and visual access. Structurally, it works with tabs, forms, elements, and the accessibility tree. Visually, it relies on screenshots and on coordinates within the viewport. The Claude Platform feature that combines these two modes is called the browser use tool.